**I want our script to print a clickable trace link for each Claude Managed Agents session. Our API key lives in a team workspace, if that changes anything.**

It does change one part of the link. A session's trace is at this address, ending in the ID that `POST /v1/sessions` returned:

```
https://platform.claude.com/workspaces/default/agents/sessions/<session_id>
```

For a session with the ID `sesn_abc123`, that gives `https://platform.claude.com/workspaces/default/agents/sessions/sesn_abc123`. The `default` segment is correct only when the API key belongs to the Default workspace. Yours doesn't, so put your workspace ID where `default` appears and leave the rest of the path as it is. Managed Agents itself is in beta, under `managed-agents-2026-04-01`.